During a cleanup of his company's Anthropic organization, Marcus, an identity administrator, needs to retire an issuer entry that a former project registered. He types `.delete` in his TypeScript editor and gets no suggestion.

Federation issuers in the Anthropic TypeScript SDK are `FederationIssuer` objects managed through `client.organization.federation.issuers`, and this resource lists `archive` rather than a delete method. `archive` takes only the issuer's ID, sends POST /v1/organizations/federation_issuers/{federation_issuer_id}/archive and returns the `FederationIssuer`. The other methods work under /v1/organizations/federation_issuers: `create` and `update` use POST, and `retrieve` and `list` use GET.

```ts
client.organization.federation.issuers.create({ ...params })
client.organization.federation.issuers.retrieve(federationIssuerID)
client.organization.federation.issuers.update(federationIssuerID, { ...params })
client.organization.federation.issuers.list({ ...params }) // -> FederationIssuersPageCursor
client.organization.federation.issuers.archive(federationIssuerID)
```

Every method except `list` returns a `FederationIssuer`.